Fourteen database and warehouse systems appear in the connection list of one Claude marketplace plugin: PostgreSQL, MySQL, MariaDB, Oracle, SAP HANA, SQL Anywhere, Microsoft SQL Server, Azure SQL Database, Snowflake, BigQuery, Redshift, AWS Athena, Databricks and ClickHouse. Microsoft Fabric and Azure Synapse are absent from that list but are named in the summary line of the same listing. The plugin that claims these connections is Blaze SQL, also written BlazeSQL.